Devon inherited an old summarising tool from a former colleague at a local newspaper. It glues together one long prompt string using two constants imported from the `anthropic` package, then sends it with `client.completions.create()`. On version 1 of the Anthropic Python SDK the imports fail, and Devon goes looking for the constants' new names.

There are none. Version 1 removed `anthropic.HUMAN_PROMPT` and `anthropic.AI_PROMPT` with no replacement constant. They went away together with the legacy Text Completions API: `client.completions.create()` (the `/v1/complete` endpoint) and its types `Completion` and `CompletionCreateParams` were removed as well.

The fix is to move the call to `client.messages.create()`, the Messages API. Every current model is served through the Messages API, and it has been the recommended interface since 2023. Renaming imports will not rescue the `0.x` code, because the method it calls is gone too.